# Runbook: rotating keys created in the Claude for Government tenant admin portal

This runbook is for tenant administrators in Claude for Government. It covers API keys that were created in the tenant admin portal, as opposed to the organization admin portal. Rotating means replacing the key that a tool uses with a new one and then revoking the old one.

**Where to work.** Open the tenant admin portal and go to **Settings > Admin API keys**. If the portal shows **Settings > Compliance API keys** instead, use that page. From there the procedure is the same one that applies to keys in the organization admin portal.

**Rotate without interrupting the tool.**

1. Create a new key with the same choices under **This key can read** as the key being replaced.
2. Point the tool at the new key.
3. Check that the tool is still receiving data.
4. Revoke the old key only after that check passes.

**Revoke.** Identify the key by the last characters shown in its **Key** column. Click **Revoke** in its row, then click **Revoke** in the dialog. Check the characters before confirming, since revocation applies at once and can't be reversed. The next request made with that key returns a 401 error.

**Don't rely on the settings to retire a key.** Switching off **Tenant usage keys**, **Compliance API**, or **Analytics API** revokes nothing. When the setting is turned on again, every key that wasn't revoked works again. A key that should never work again has to go through the revoke step above.